**Q: Nightly PHP job, nobody watching. If it crashes while a Claude Managed Agents tool call awaits approval, what should it do on restart?**

Scan the history from `events->list()` for any tool call with permission `ask` that has neither a confirmation nor a result. Such a call is still paused and needs an allow or deny, exactly like a paused call on the live stream. For an unattended run, the answer is deny:

```php
use Anthropic\Beta\Sessions\Events\ManagedAgentsUserToolConfirmationEventParams;

// $event is the paused agent.tool_use or agent.mcp_tool_use event from history
$client->beta->sessions->events->send(
    $session->id,
    events: [
        ManagedAgentsUserToolConfirmationEventParams::with(
            result: 'deny',
            toolUseID: $event->id,
        ),
    ],
);
```

This form needs PHP SDK 1.0.0 or later; earlier versions require a `type:` argument on most `::with()` calls. Open the stream before listing history so that live events buffer meanwhile.